# Code review: OAuth handling in a new MCP client

The change adds authorization to a new MCP client for HTTP servers on protocol version 2026-07-28. Three problems block approval.

**1. The token travels in the URL.** The captured request line is wrong:

```http
POST /mcp?access_token=eyJhbGciOiJSUzI1NiIs... HTTP/1.1
```

The token endpoint returns JSON with `access_token`, `token_type` (`Bearer`), `expires_in` (for example `3600`) and `scope` (for example `mcp:tools`). The `access_token` value belongs in the `Authorization` header of each HTTP request, never in the URL. The corrected head of the request:

```http
POST /mcp HTTP/1.1
Host: your-server.com
Authorization: Bearer eyJhbGciOiJSUzI1NiIs...
Content-Type: application/json
Accept: application/json, text/event-stream
MCP-Protocol-Version: 2026-07-28
Mcp-Method: tools/list
```

The JSON-RPC body is fine as submitted. Its `params._meta` holds `io.modelcontextprotocol/protocolVersion`, `io.modelcontextprotocol/clientInfo` with `name` and `version`, and `io.modelcontextprotocol/clientCapabilities`.

**2. One set of credentials is sent to every authorization server.** Pre-registered credentials, meaning a client ID and any secret set up ahead of time, may be built into the client or entered by the user. Either way they belong to the authorization server that issued them. Key the credential store by `issuer`, and never offer an entry to another authorization server.

**3. The client registers through Dynamic Client Registration (DCR).** DCR has been deprecated as of `2026-07-28`. A new implementation should use Client ID Metadata Documents (CIMD), where the `client_id` is an HTTPS URL serving a JSON description of the client. The DCR fallback is for existing clients. They can use it ahead of prompting the user for an ID and secret, when the authorization server has no CIMD support and permits runtime registration at its `registration_endpoint`.